The deviation-reporting guidance in the clinical-trial-protocol skill, from Anthropic's life-sciences repository, sends every protocol deviation to the trial sponsor. Timing depends on class: major deviations are reported immediately, within 24 hours, while minor deviations go through routine reporting along with data transmission. Major deviations are also reported to the institutional review board (IRB) according to IRB requirements, typically within 5-10 days. For documentation, a deviation log is maintained at the site.